Returning a self-hosted Claude Managed Agents deployment to service after a database restore depends on one piece of evidence, which is an agent successfully running a command. Until you have it, leave clients stopped, and keep them stopped through any troubleshooting that a failure calls for. Afterward, check when idle cleanup can safely come back on. Scheduled deployments that you paused go back to their creators, who unpause those still wanted. The evidence itself comes from a test session that you start on the restored deployment.